When a system appears on a Claude for Manufacturing gaps list as "connector options not reviewed", the user answered "later" and thereby ended Step 12 of setup, which can be deferred. Even when that step runs, it only presents options. Authenticating a connector is always initiated by its owner, so Claude is told not to describe setup steps for unsupported systems, try a connection or accept a credential. The decision rests with the plant and the connecting falls to `custom-connector`, not to the `onboarding` skill.